**`verify` only looks at the signature and returns a bool, right?**

*That's how I've been picturing the Claude Rust SDK's webhook helper for Managed Agents, so I planned an `if` around it and a separate timestamp check afterwards.*

Both parts of that picture are off. The beta method `client.beta().webhooks().verify` checks two things on a Managed Agents webhook delivery: its signature and its timestamp. And what you get back when the checks pass is the parsed event, not a yes or no.

```rust
// Checks signature and timestamp; `event` is the parsed webhook event.
let event = client.beta().webhooks().verify(&body, &headers)?;
```

Bind the result and work with it directly. For `body`, supply the raw request body as it arrived.